Overriding `execute(context, name, input)` in the Anthropic Python SDK's beta computer toolset (`computer_toolset_20260801`) has a side effect: every tool is marked as served, and the model is offered all of them. Ordinarily a tool your `BetaAbstractComputerToolset20260801` subclass doesn't override is sent to the API as `enabled: false`. Once `execute` is overridden, you turn off the tools you don't serve through the `configs` constructor option.

```py
# MyDesktop overrides execute and does not serve zoom
desktop = MyDesktop(backend, confirm=confirm, configs={"zoom": {"enabled": False}})
```